The ERP administrator at a small plant exports booked hours with one total per operation, because that is all the export carries. He asks whether those totals can still be tested against the planned times.

They cannot be checked against a run standard. The backflush check in the Claude for Manufacturing plugin's data-consolidate skill compares actual run hours per unit with the run standard in the routing, the file of planned setup and run times. A lumped figure with no setup and run split gives no separate run hours for that comparison. The skill accepts such a figure as hours booked in an operation actuals file, but it has Claude state in the row's `confidence_reason` field that the figure cannot be checked against a run standard, and leave the row as `recorded`.